**File contents sit in external storage, so enabling files costs the server no RAM, correct?**

Not correct. Plan for 1 GiB of additional memory when you turn on the Files API (in preview) for self-hosted Claude Managed Agents.

On Kubernetes, raise the memory in the `server` block of the server values file. Starting from the chart's default memory, the result is:

```yaml
server:
  resources:
    requests: {memory: 2560Mi}
    limits: {memory: 7Gi}
```

Those figures hold only for the chart's defaults. If you've already changed the memory settings, add 1 GiB to your own values. On Docker Compose, check that the host has 1 GiB of memory to spare before you add the file store setting.